**Adding a second row to the trusted-key file**

A freight-tracking company keeps a small file of signers that its verifier trusts. It has one entry, and the developer wants to fill in the other announced signer ahead of time.

The file guards checkpoints, the signed statements that cover the Access Transparency transparency log, a beta feature that eligible customers read through the Compliance API. The second signer is the ML-DSA-65 key:

```text
key hash:    acf4766b
fingerprint: acf4766bb0f726acbfadbd97c1234eaafdc2ff8442dbc7e56f4b8ac8528d336a
algorithm:   ml_dsa_65
```

Its start date is 2027-02-05, and from that day it signs alongside the ECDSA key `1dff5fe4`. The existing entry therefore stays in the file, because the ML-DSA-65 key is an addition and both keys sign. The fingerprint is the SHA-256 of the key's DER `SubjectPublicKeyInfo`, and it is the value to match; the eight-digit key hash only selects which key a signature line refers to.